**Sending Claude Code requests to a different destination**

When Claude Code requests need to go somewhere else, the destination is changed with an environment variable named `ANTHROPIC_BASE_URL`. Anyone planning to route Claude through an LLM gateway should follow the Claude Code guidance on LLM gateways for that setup. Picking a model alias such as `opus` or `sonnet` is done with `/model` or `--model`.